**Q: Short one: self-hosted Claude Managed Agents, a worker I launch myself, three spreadsheets to process. Where do they go, and where do results show up?**

A: Both answers are the working directory, which is where the agent keeps its files in its sandbox. When the sandbox runs on a worker that you start, the sequence is:

1. Put the three spreadsheets in the working directory.
2. Send the message that asks the agent to process them.
3. Read the results from that same directory afterward.

The files have to be in place before the message goes out. No API serves the working directory, so in this setup you move the files in and out of it yourself.